**Where the ngrok plugin works**

The ngrok plugin, listed in the Claude marketplace, works with endpoints in four kinds of places: a user's laptop, servers, Kubernetes and device fleets. Its listing names one more ability that is tied to Claude Code: "In Claude Code it can also start tunnels from your machine." Starting tunnels from the user's own machine is described only for use in Claude Code.